**Do I have to format the trace header by hand? My Python worker posts Managed Agents events with a bare HTTP library and I want Claude's spans in its trace.**

No, OpenTelemetry's `TraceContextTextMapPropagator` does it. Build the headers dict, then inject the active span's trace context into it before you POST:

```python
import os
import httpx2
from opentelemetry.trace.propagation.tracecontext import TraceContextTextMapPropagator

headers = {
    "x-api-key": os.environ["ANTHROPIC_API_KEY"],
    "anthropic-version": "2026-10-21",
    "anthropic-beta": "managed-agents-2026-04-01",
    "content-type": "application/json",
}
TraceContextTextMapPropagator().inject(headers)

httpx2.post(
    f"https://api.anthropic.com/v1/sessions/{os.environ['SESSION_ID']}/events",
    headers=headers,
    json={
        "events": [
            {
                "type": "user.message",
                "content": [{"type": "text", "text": "Summarize the open issues"}],
            },
        ],
    },
)
```

The Claude API reads that context from the W3C `traceparent` header and nests its spans under yours. Use the same injection when you create a session. If the header's sampled flag is off, the API emits no spans for the request.